**From user approval to a configuration response**

To return the right person's configuration, a Claude Desktop bootstrap server in device-code mode reads the claims in the valid bearer that accompanies `GET <bootstrapUrl>` and looks the user up from them. The app earned that bearer by waiting for approval: it kept polling with the `device_code` and `grant_type=urn:ietf:params:oauth:grant-type:device_code`, receiving `{"error":"authorization_pending"}` for as long as the user had not approved. Once the user did, the reply held an `access_token` and its `expires_in`. The URL that handles this polling is the server's `token_endpoint`.